**Does the compliance groups endpoint return a plain array?**

*I'm writing types for the Claude API's `/v1/compliance/groups` response, and I modeled it as a bare list of groups. Is that the right shape?*

The response is an object that wraps the list. `GET /v1/compliance/groups` returns three top-level fields: `data`, an array of group objects; `has_more`, a boolean; and `next_page`, which is a string or null. With each group shortened to two of its fields, a response looks like this:

```json
{
  "data": [
    {
      "id": "rbac_group_012rppKaSVsmTo6NqRDXQXNF",
      "name": "Engineering Team"
    }
  ],
  "has_more": true,
  "next_page": "cGFnZV90b2tlbl9leGFtcGxlXzE3MzQ1Njc4OTA="
}
```

Read the groups from `data`, and declare `next_page` as nullable in your types.